Claude Platform on AWS tracks the first-party Claude API with same-day parity, meaning its API surface keeps pace with what Anthropic offers directly. The reason is who runs it: Anthropic operates the service, even though requests travel through AWS infrastructure. The match is not absolute. Some individual features are exceptions, so a developer who depends on one particular feature should check that feature's availability on Claude Platform on AWS before assuming it is there.